Menu costing at a catering company happens in spreadsheets. A developer built a small service that reads exported rows and asks Claude, through the Messages API, to explain margin changes. The kitchen managers would prefer to skip the export and work with Claude inside the workbook, and the developer wonders whether the company's no-storage agreement with Anthropic would carry over.

The in-workbook product is Claude for Excel, and it is not currently eligible for zero data retention (ZDR). The company's agreement, legacy zero data retention (Legacy ZDR), means Anthropic does not store prompts or responses at rest after the API response returns, except where needed to comply with law or combat misuse. It covers eligible features of the Messages API, so the existing service can stay within it, while Claude for Excel falls outside. The contract terms or the Anthropic account representative give the latest eligibility status.